A help-desk technician, Ingrid, has two odd Claude Code tickets. On a Windows machine that runs Claude Code inside a restricted sandbox, every file operation is refused. On a Mac, a designer dragged a screenshot into the prompt and got a `Refusing to read` message, although nothing was modifying that image.

Claude Code refuses a read, write or search when it can't confirm that a path still leads to the location its permission check approved. Normally such a refusal needs no action, but these two patterns call for an upgrade.

When the refusal appears for every file on Windows inside an AppContainer or restricted-token sandbox, upgrade Claude Code to v2.1.265 or later. When a read refusal appears on macOS for a file that nothing is rewriting, such as the dragged screenshot, upgrade to v2.1.273 or later. Ingrid closes each ticket by moving that machine to the matching version.